A user types a follow-up question after a finished tool-assisted answer, and all the earlier thinking blocks disappear from the model's context. The trigger is the message type: it is a user message other than a tool result. This stripping is the default for the Claude models that keep thinking only for the current turn. That group consists of Claude Haiku 4.5 plus four models where a platform still serves them, namely Claude Opus 4, Claude Opus 4.1, Claude Sonnet 4 and Claude Sonnet 4.5.